Only requests that opt in leave anything behind for a later prompt cache comparison on the Claude Messages API. For those requests, the stored summary is filed under the `id` of the response, belongs to the organization and workspace where the request ran, and lapses after a short period. Requests that do not opt in produce no such summary. The summary is the cache diagnostics fingerprint, and opting in means adding a `diagnostics` object to the request body, such as this one for a first turn:

```json
{ "diagnostics": { "previous_message_id": null } }
```